`CLAUDE_CODE_TMPDIR` is the environment variable that moves Claude Code's temp directory, which is where Claude Code creates each session's scratchpad, the per-session directory for Claude's temporary files. The temp directory's paths on each platform are:

* **macOS**: `/private/tmp/claude-<uid>/`
* **Linux**: `/tmp/claude-<uid>/`, or `$TMPDIR/claude-<uid>/` when `$TMPDIR` is set
* **Windows**: `%TEMP%\claude\`

Setting the variable changes where this directory lives.